**New here. The pulse output has `periods.json` and `figures-short-page.csv` in it. What reads those?**

The script `render_short.py` reads them. In the morning-plant-pulse skill of Anthropic's Claude for Manufacturing plugin, the compute engine `pulse_compute.py` writes both files for the short version of the Operations page, which is described in `short-page.md`. The full Operations page needs neither file. It is built from `pulse_model.json`, and its figures block is `figures.csv`. The skill also says the two short-page files are meant for the rendering script rather than for Claude, and it tells Claude not to read them into its reply.